**Q: I'm an Admin on our company's Claude Enterprise organization and my manager asked me to turn on HIPAA. Can I accept the BAA myself, or could one of our Owners do it?**

Neither, unless that Owner is the Primary Owner. On a Claude Enterprise organization, the Primary Owner is the only person who can accept the Business Associate Agreement (BAA) and enable HIPAA. Other Owners and Admins can't go through the flow on the organization's behalf.

Ask your Primary Owner to sign in to Claude and complete enablement under Organization settings > Data and privacy, in the HIPAA Compliance section. Let them know that the change can't be reversed from organization settings once the BAA is accepted.